To save time, a developer tuning a support-ticket router built on Claude reruns only the tickets that failed last time. The round-by-round scores now come from different sets of tickets, and she can no longer tell whether round five beats round two.

The `/claude-api hillclimb` workflow, a loop of changing an app and measuring it against a fixed eval, calls for running the full eval in every round. That means every case, at the chosen rep count, which is the number of times each case is repeated.

Running the entire set each round keeps every score in the history directly comparable. When the wait is the concern, the lever is the runner's concurrency, kept maxed out up to the rate limit provided that retries back off with jitter, while the set of tickets stays whole.